Claude-Agent is the token that appears in the User-Agent header of requests from Anthropic-hosted browsers, which some Claude products, including Claude Duet, use to complete tasks for users. It is also the label under which Anthropic publishes the IP addresses that this traffic comes from. With the token and the published addresses, website owners can recognize this agentic browser traffic and decide whether to allow it. The header can be sent by anyone, so the IP address is what confirms the traffic.